**On Claude's Git providers page I see both Disallow and Unlink. Aren't they basically the same button?**

They do different things. Selecting an account under **Allowed** and clicking **Disallow** takes it off the allowed list, and its link stays. Unlinking an allowed account ends the link and removes the account from the allowed list too.

The allowed list holds the GitHub accounts you approve for the **Only allowed accounts can be linked** setting on Team and Enterprise plans. To review what falls outside it, expand **Not allowed** for organizations and **Linked personal accounts** for personal accounts. From there, select the linked accounts you want gone and click **Unlink**, or click **Allow** for those you're keeping.